**Q: My error handler for fetching work items branches only on HTTP status. That's enough to tell failures apart, isn't it?**

Not for this endpoint. The Claude API's beta Get Work Item call, `GET /v1/environments/{environment_id}/work/{work_id}`, which retrieves one unit of work in a self-hosted environment, has two specific error codes that share HTTP status 400:

- `claude_code_key_creator_not_member`
- `organization_on_hold`

To distinguish them, read `error.details.error_code` in the response body, since each code arrives as the value of that field. Keep your status-based handling as a fallback. Besides these two codes, the endpoint can return the general HTTP errors that any Claude API method can return.